# Comparison Table: Six Ways a Value Can Reach, or Miss, the Wire in Go

The Anthropic Go SDK offers several tools for controlling what a Claude API request contains beyond ordinary field assignment. The table compares them using placeholder types, where `p` is a request struct.

| Code | Result in the request |
| --- | --- |
| `Origin: anthropic.Origin{}` | Key left out, since a zero `omitzero` struct counts as omitted |
| `p.Name = param.Null[string]()` | `null` in place of an optional string |
| `p.Point = param.NullStruct[Point]()` | `null` in place of a struct |
| `p.SetExtraFields(map[string]any{"x": 0.01})` | `x` sent as a float where the API specifies an int |
| `param.Override[anthropic.FooParams](12)` | The number 12 in place of an object |
| `param.SetJSON(b, &params)` | The stored JSON in `b`, for a `MessageNewParams` |

The first three rows show that omission and `null` are separate operations. To see which one happened, call `param.IsOmitted(any)`, which confirms whether an `omitzero` field (a union's variant field included) is present, or `param.IsNull`, which is true after either null helper has been used.

`SetExtraFields` adds non-conforming fields to the body, and an extra field replaces any struct field whose key matches. For security reasons, feed it trusted data only.

The last two rows both substitute something for a struct. `param.Override[T](any)` is the general mechanism for any custom value. When the goal is rebuilding parameters from raw JSON, prefer `param.SetJSON`, available from SDK v1.20.0: there is no type parameter to write, and the call makes it plain that a round trip is intended.